The owner of a small tour company offers a dropdown of models in her planning chat. She worries that someone could skip the dropdown, write their own request and name a model she never chose to offer.

Her app is a fork of the road trip planner quickstart from anthropics/claude-quickstarts. There, picking a model adds a `model` override, a per-session replacement for the stored agent's model, when the Claude Managed Agents session is created. The quickstart checks that override against the picker's list in `src/lib/models.ts` before the value reaches `sessions.create`. As a result, a caller cannot run the agent on a model that the app did not offer. The README counts this check among three protections that need to stay in any fork, alongside the session ownership check and the check on where `/api/*` requests come from.